Field position is unreliable in Claude Opus 5.6 output: every field of a strict tool's input, and any optional field, may appear in any order, so look values up by key. Block position matters in a different way. An early `text` block in a structured outputs response may contain JSON that was never finished, which makes the last `text` block the one to parse. Python and TypeScript code should also catch the JSON error that can come from `client.messages.parse()`.